**Review checklist for a Zoom Virtual Agent web integration**

A reviewer can compare a web integration with the six-step lifecycle that the virtual-agent skill of the Zoom plugin for Claude lays out for Zoom Virtual Agent. The checks below follow the skill's order, with one spelling check at the end.

- **Script injection.** Confirm that the page injects the script with an API key and env as its first step.
- **Readiness.** Look for a wait for readiness straight after injection.
- **Listeners.** Event listeners should be registered third, once that wait is over.
- **Control calls.** These belong in fourth place, behind listener registration.
- **User variables.** The fifth step refreshes user variables through `updateUserContext()`. The skill marks this step as optional, so an integration without it still matches the lifecycle. Where the call is present, the skill's order puts it after the control calls.
- **Teardown.** The sixth and last step is to remove event listeners during page teardown. Check that the listeners registered in step three are taken away here.

One method name deserves a close reading wherever it turns up in the code. The skill writes it as `ChangeCampaign(id, channel?)`, beginning with a capital C, whereas its other listed methods, such as `endChat()` and `updateUserContext()`, begin in lowercase. The method takes an `id`, and `channel` is an optional argument, so a call that passes only an `id` fits the listed signature.